**We're new to letting an agent touch our code, and honestly my manager's first two questions were "how do we know what it did?" and "who's spending what?" Does Kilo by Anaconda answer either of those?**

Its listing on the Claude marketplace addresses both under audit and cost control. On the first question, Kilo by Anaconda lets users see what the agent changed and why it made those changes. On the second, spend can be tracked by team. The listing separately says an organization can set team budgets as part of the product's governance settings, so team-level tracking sits alongside team-level budgets.